**Q: I'm new to the Zoom Web SDK. Is there a way to find out whether breakout rooms will work in a meeting before I try making them?**

Yes. Call `ZoomMtg.BreakoutRoom.getBreakoutRoomOptions` first, as the breakout-rooms reference in the Zoom plugin for Claude (anthropics/knowledge-work-plugins) recommends. The method takes a `success` callback, and the response passed to it carries a flag at `response.result.isSupportBreakoutRoom`. Create the rooms only when that flag is true:

```javascript
ZoomMtg.BreakoutRoom.getBreakoutRoomOptions({
  success: (response) => {
    if (response.result.isSupportBreakoutRoom) {
      // Proceed to create rooms
    }
  }
});
```

Your call to `ZoomMtg.BreakoutRoom.createBreakoutRoom` belongs inside the `if` block, so it is skipped when breakout rooms are not supported.